Microsoft Foundry, when chosen to answer the model calls of a self-hosted Claude Managed Agents server, becomes the endpoint that the server connects to in place of Anthropic. Anthropic nevertheless operates the model and processes those calls. Each one has the `User-Agent` header and the `metadata.user_id` body field. The headers `anthropic-managed-agents-session-id`, `anthropic-managed-agents-agent-id`, and `anthropic-managed-agents-environment-id` are never sent to Microsoft Foundry.